**Briefing: Duvo's industry focus and plans**

Duvo is a software startup in the EMEA region that builds AI agents entirely on Claude. The agents run procurement, supply chain, and category management processes for multi-billion-euro retail and CPG (consumer packaged goods) companies. This briefing covers the direction the company described in Anthropic's customer case study about it.

**Current focus.** At the time of the case study, Duvo was doubling down on retail and CPG, the industries its customers already came from.

**Next industries.** Manufacturing and logistics were named as the ones to follow.

**The opportunity, as Duvo sees it.** Marek Paris, Duvo's co-founder and CPTO, described a large amount of unserved work in retail and CPG. "There are dozens of high-value operational processes in this industry that have never had a proper system of action," he said. Duvo has a related term, "abandoned work," for processes worth millions that nobody runs because there are not enough hours in the day. Operations teams at its customers cover the top 20 suppliers and the most urgent issues, while hundreds of smaller actions go untouched.

**The stated aim.** Paris framed the company's purpose as a matter of execution, since these teams already know what needs to be done. "We wanted to close that gap between knowing what should happen and actually making it happen," he said. He gave the intended scope as "Across every transaction, every supplier, every system." The systems that Duvo's agents work across include ERPs, supplier portals, spreadsheets, email, and even phone calls.